A voice kiosk in a hotel lobby crashes when its code reads the first item of Claude's reply and expects a function name there. The item holds a sentence.

In the Claude Messages API this is normal. With `tool_choice` at `auto`, Claude frequently says what it is about to do before calling a tool, so the assistant's `content` array can carry a `text` block and then a `tool_use` block:

```json
{
  "role": "assistant",
  "content": [
    {"type": "text", "text": "I'll help you check the current weather and time in San Francisco."},
    {
      "type": "tool_use",
      "id": "toolu_01A09q90qw90lq917835lq9",
      "name": "get_weather",
      "input": {"location": "San Francisco, CA"}
    }
  ]
}
```

The kiosk should select blocks by their `type` field. It can speak the `text` block aloud so the guest knows what is happening, then run `get_weather` with the `input` from the `tool_use` block.